**Why commits and pull requests don't come with a repository added to Claude**

After adding a GitHub repository to a Claude chat or project, you might expect its commit history and pull requests to arrive along with the code. They don't, and neither does other metadata. The content that reaches Claude consists of the names and contents of files from one specific branch, which is the full scope of what the GitHub integration retrieves.